**Turning a GitHub repository into a Claude organization marketplace**

Two credentials are involved when a Team or Enterprise admin links a plugin repository to Claude: the admin's personal GitHub token proves access, and Cowork's GitHub App installation token does the syncing afterward. The Claude GitHub App should be installed in the repository, which is the thing to verify when a repo fails to show up. Cowork and Skills must both be on. The repository is typed as owner/repo, such as `acme-corp/claude-plugins`, after going to Organization settings > Plugins & skills > "Marketplaces," clicking "Add plugins," and choosing "Sync from GitHub."